**Q: Leftover beta headers are harmless, aren't they? Our Claude Sonnet 4 code sends `fine-grained-tool-streaming-2025-05-14`, and I planned to keep it for the browser agent we're building on Claude Sonnet 5.6.**

A: That one will fail for your agent. On Claude Sonnet 5.6, sending `fine-grained-tool-streaming-2025-05-14` with a browser use or computer use toolset returns a 400 error. Remove the header and use its replacement, which is a per-tool setting. Add this field to each user-defined tool that needs it:

```json
{"eager_input_streaming": true}
```

The same swap applies to code migrating from Claude Sonnet 4.5 or Claude Haiku 4.5, which might send the header as well.